**`ledger_system(tag)` and cold-cache tests**

`ledger_system()` is a Python helper in the Claude Cookbook's latency optimization notebook that builds a system prompt starting with a tag. The tag comes before the instructions (`MEMO_SYSTEM`) and the paid-claims ledger lines (`LEDGER_ROWS`) of the notebook's fictional insurer. Passing a tag that nobody has sent before yields a prefix the Claude API prompt cache has never seen, so the request is tested against a cold cache, one with nothing stored for that prefix.

```python
def ledger_system(tag, ledger_rows=None):
    paid = "\n".join(LEDGER_ROWS[:ledger_rows])
    return f"({tag})\n\n{MEMO_SYSTEM}\n\n=== PAID CLAIMS ===\n{paid}"
```